Letting Claude read company data without showing it anything beyond an employee's existing access was the design behind six enterprise integrations at one shingle manufacturer. Each uses the Model Context Protocol (MCP). Together they connect Claude to 47,000 documents, to SAP and Salesforce, and to plant historians, which store the sensor data recorded in the plants. Anthropic's customer story reports this arrangement for TAMKO Building Products of Galena, Kansas.